**Q: Sometimes I only have time for a handful of questions on one subject. Is there a quick mode in the claude-for-legal bar prep skill, and does it remember how I did?**

There is, and it does. In the bar-prep-questions skill of Anthropic's law-student plugin, `--session <n>` runs a focused N-question session on a specific subject and tracks your performance. Results are written back to `study-plan.yaml`, in `~/.claude/plugins/config/claude-for-legal/law-student/`, under the key `session_history` so that the study plan adapts.

You can also trigger a session with ordinary phrasing. The skill lists these examples:

- "let's do 5 questions on Contracts"
- "run me 10 Evidence questions"
- "/law-student:session Evidence 10"